One answer from Claude within a period is enough for a person to count as active for that period in Claude for Government, and someone who received many answers is still counted as one distinct person. Organization owners find these counts, given over fixed daily, weekly and monthly periods, in the Active users section of the Analytics page.